**I edited the system prompt on a Claude Haiku 5.5 conversation to trigger a prefix check failure and got a 200 with empty `input_transformations`. Am I safe?**

That result tells you nothing. The prefix check fails thinking blocks whose preceding `system`, `tools`, or messages changed. Sent to the Claude API with the beta header `thinking-binding-controls-2026-08-01` and `prefix_mismatch_behavior` unset, your test has three possible outcomes:

* **A 400 error saying `bound to a different conversation`:** the request was rejected.
* **A 200 with `thinking_mismatch_allowed` entries in `input_transformations`:** there was no error, and each named block reached Claude.
* **A 200 with an empty array:** no block failed.

You got the third, so confirm that the conversation holds a thinking block from Claude Haiku 5.5, then retry.